**Decision Guide: Diagnosing Problems with the ActiveCampaign Plugin for Claude**

When email marketing in ActiveCampaign underperforms, the symptom points to a particular part of the ActiveCampaign plugin for Claude.

**Are emails going to spam, or are bounce rates high?**
These are deliverability issues, and `deliverability-advisor` is the component that diagnoses and fixes them. It is also the match when the topic is sender reputation or domain authentication, which the plugin's listing names as SPF/DKIM/DMARC.

**Is a particular automation not working?**
Debugging of this kind belongs to `automation-builder`. Besides troubleshooting marketing automations, it designs and optimizes them, so it also serves a user who wants to build a workflow, set up triggers or create a drip sequence (a series of emails sent over time).

**Is it unclear which automation needs attention?**
The `/automation-audit` slash command reviews the active automations and surfaces those worth a look. It reports entered/completed counts, likely drop-off and stale workflows, together with recommendations.

**Is the question about results?**
`reporting-analyst` analyzes campaign performance, automation results, email metrics and engagement trends. It is meant for a user who asks how campaigns performed, wants reports or has marketing analytics questions.

Automations appear under three of these headings with different aims. `/automation-audit` surveys the active ones, `reporting-analyst` analyzes their results, and `automation-builder` designs, troubleshoots and optimizes them.